The transcript deep link in an eval hill-climbing report for a Claude-powered app has this form:

```
report.html#tab=transcript&ex=<case_id>&cmp=<vN>&rrep=<k>
```

`ex` takes the case id, `cmp` the variant and `rrep` the rep number, so a single click opens that exact transcript. The analyzer subagent appends the link to traces it cites as evidence, but only when `report.html` was built by the full viewer.